**Exercise set: reading write rules on macOS in Anthropic Sandbox Runtime**

In Anthropic Sandbox Runtime (srt), `filesystem.allowWrite` lists the paths a sandboxed process may write, and `filesystem.denyWrite` blocks paths inside them. On macOS these entries may be git-style glob patterns, much like those in `.gitignore`.

**1. What does `"allowWrite": []` permit?**
An empty array means no write access, apart from a few paths that srt makes writable without listing.

**2. The current directory is allowed and `"denyWrite": [".env"]` is set. Can `.env` be written?**
No. `denyWrite` takes precedence over `allowWrite`. Reads work the other way round, with `allowRead` overriding `denyRead`.

**3. Does `*.ts` cover `foo/bar.ts`?**
It does not. A single `*` matches any characters except `/`, so it covers `foo.ts` only. A double `**` crosses `/`, which is why `"allowWrite": ["src/**/*.ts"]` reaches all `.ts` files in `src/` and its subdirectories.

**4. How do `file?.txt` and `file[0-9].txt` differ?**
The `?` stands for any one character other than `/`, so the first matches `file1.txt`. Brackets limit the match to the characters in the set, so the second matches `file3.txt`.

**5. What does `[*]` match?**
It matches a `*` in a name. Everything between brackets is a member of the set, including `*` and `?`.

**6. Is `[user-id]` a character set?**
No, because a range in it runs backwards. The same holds for `backup[2024-01-15]`, and the empty brackets in `list[].ts` spell no set either. Such brackets are taken as the text they are, on every platform. The rest of the entry keeps working as a pattern, as in `app/**/[user-id]/*.env`.